**CMEK's effect on Claude Enterprise features**

CMEK, short for customer-managed encryption keys, alters the product for everyone in a Claude Enterprise organization. Once a key is added, some features turn off or change for every user, and adding the key can't be undone. Learn which features are affected before you begin, and tell users what changed afterward. For a trial run with an Azure Key Vault key, use a separate organization.